**A colleague's trace link leads to an error page**

Someone shares `https://platform.claude.com/workspaces/default/agents/sessions/{session_id}` for a Claude Managed Agents session that was started with a key from a non-default workspace. The Anthropic Console looks only in the workspace named by the link, since it has no session route that ignores workspaces, and it will not forward the visitor on its own. The result is the "Session not found" page, where clicking "Search workspaces" finds the session.